**Analytics > Claude Chat**

Analytics > Claude Chat shows usage metrics for Claude Team and Enterprise organizations in three groups. Chats: chats per day, percentage of users with 1 or more, total chats and top members. Projects: projects created per day, percentage of users with 1 or more, the users, conversations and messages of each project, and top members. Artifacts: artifacts created per day, percentage of users with 1 or more, and the top 10 users. Project metrics cover classic projects only. Activity in the new version counts toward the product it bills to, without a per-project breakdown in the dashboard.